A feature that turns out to be unsupported for Claude Sonnet 5.6 on Microsoft Foundry may trace back to how the model was deployed. The default form of hosting lacks support for some features and is unavailable to some Azure subscriptions. That default is named **Hosted on Azure**. Because the same choice also determines where prompts get processed, make it deliberately: deploy `claude-sonnet-5-6` using **Custom settings** and pick the hosting option there.